`always_ask` is the Claude Managed Agents permission policy that holds a tool call for your approval. The session emits a `session.status_idle` event with `stop_reason.type: requires_action`, then stays paused until you send a `user.tool_confirmation` event. MCP toolsets (`mcp_toolset`, which grants access to a connected MCP server's tools) use `always_ask` by default. With async tools, only the call needing confirmation waits, and `session.status_idle` might not arrive.